Colleagues can see a task, correct it and pick it up to continue it when the task stays in the channel it belongs to. Keeping it there has a second benefit: what Claude learns along the way helps every member of that channel. For these reasons, people using Claude Tag, the product for working with Claude in channels and threads, are advised to work where the team works.